A revenue-cycle consultant works with both a clinic network and an insurer. She wants to try a tool that turns clinical notes into diagnosis codes, and she needs to know whether it suits both clients and how to get it running.

The ICD-10-CM Coding Skill is meant for payers and providers, which covers the insurer and the clinics. It is installed as part of the Claude for Healthcare plugin, using two commands in this order:

```
/plugin marketplace add anthropics/healthcare
/plugin install healthcare@healthcare
```

The first command adds the anthropics/healthcare marketplace, and the second installs the plugin. The plugin bundles other healthcare skills too, but skills only load when relevant, so she installs once and uses what applies. Because the plugin is experimental and provided as-is for evaluation against test/sandbox systems, her trial should run on a test system.